**Q: Our router switches between Sonnet and Opus depending on the task. Which exact model IDs can I put in the pool if every call sends a plain JSON schema?**

Structured outputs with a raw JSON schema (passed in `output_config.format` so Claude's response follows it) are supported on eleven models from those two families.

Sonnet has four: `claude-sonnet-5-6`, `claude-sonnet-5-5`, `claude-sonnet-5` and `claude-sonnet-4-6`.

Opus has seven: `claude-opus-5-6`, `claude-opus-5-5`, `claude-opus-5`, `claude-opus-4-8`, `claude-opus-4-7`, `claude-opus-4-6` and `claude-opus-4-5-20251101`.

Copy the IDs exactly into your router's configuration. Among these eleven, only `claude-opus-4-5-20251101` carries a date suffix.